A pharmacist advising a software team is asked how the directions on a test order, "Take 2 tablets every 6 hours as needed", should be stored so that both the sentence and its numbers are kept.

The sample FHIR R4 MedicationRequest, the resource for a medication order, shows one way. It comes from the `fhir-developer` skill of Anthropic's Claude for Healthcare plugin, which is experimental and not validated for clinical use. The drug is coded with RxNorm, under the system `http://www.nlm.nih.gov/research/umls/rxnorm`. Dosing goes in a `dosageInstruction` array. Its entry holds the sentence in `text`, the schedule in `timing.repeat` (`frequency`, `period`, `periodUnit`), and the amount in `doseAndRate` with a `doseQuantity`.

```json
"dosageInstruction": [{
  "text": "Take 2 tablets every 6 hours as needed",
  "timing": {"repeat": {"frequency": 4, "period": 1, "periodUnit": "d"}},
  "doseAndRate": [{"doseQuantity": {"value": 2, "unit": "tablet"}}]
}]
```